Roughly 100 new AI-skilled hires were joining a 1,200+ person organization simply to keep up with demand for its AI consulting. The organization was Quantium, an AI and data analytics firm headquartered in Australia. Its executive Justin Spratt cited the figure when Anthropic asked where the firm saw the biggest pull, remarking that "The bottleneck today is actually hiring."